Can an IP address separate user-initiated memory changes from ones Anthropic made? In the Claude Compliance API Activity Feed, the all-zero address cannot. A `platform_memory_updated` activity with no recorded client address leaves open whether the user or Anthropic performed it, and the same holds for `platform_memory_deleted`, `platform_memory_created` and `platform_memory_store_created`. The marker for an unrecorded client address on those types is an `ip_address` of `0.0.0.0`.